A Claude Cowork project can be created from the working folder, meaning the folder on the user's machine that Cowork reads from and writes to during a sales pipeline review. The project keeps stage criteria, instructions and memory attached. Making one is recommended for people who run their pipeline review every week.